Jonas inherited a repository from an engineer who has left. It includes a long set of instructions for Claude Code that nobody has touched since they were written, and he is nervous about removing anything, even lines whose purpose nobody can explain.

That file is CLAUDE.md, the guidance Claude loads at launch, and it should be handled like production code: never finished and always open to edits. The test for each line is whether Jonas can justify it. If he cannot, he deletes it, because a leaner file is one that Claude follows more fully.

During the same pass he moves hard rules into hooks, which are code that can block an action before Claude takes it. He also makes the remaining rules specific and checkable, words them plainly, and plans to revise again whenever Claude gets something wrong.